`delta.content.text` is the string that a client appends when accumulating Claude Managed Agents previews (event deltas, beta) by hand. After noting the `id` announced by `event_start`, the client adds each fragment to the entry at `(event_id, delta.index)` and renders the running text. An entry comes into being with the first delta for its index. When the buffered `agent.message` arrives, the preview is discarded and the message content is rendered. The lookup succeeds because `event_start.event.id`, each `event_delta.event_id`, and the buffered message's `id` are identical.